A GPL library that a company uses only internally and never redistributes is copyleft in a deployment model that does not trigger it. That finding, like a permissively licensed package whose obligations have already been met, receives the bottom grade on the severity scale: 🟢 Low. The grade comes from `/oss-review`, the open source license compliance skill in the ip-legal plugin of Anthropic's claude-for-legal, which rates GPL in a distributed binary as 🔴 Critical instead.